**We're an agency: can we retry a client's refusal from our own account?**

*The first call runs under our client's Claude API organization. Our fallback path uses our agency's credentials. Does the credit token still work?*

It doesn't. A fallback credit token (beta, header `fallback-credit-2026-07-01`) comes with a refusal and is redeemed on a retry to another model, but a retry from a different organization is turned away with a 400 `invalid_request_error`:

```text
fallback_credit_token: does not belong to this organization
```

Have the fallback path reuse the credentials that sent the refused request, which here means your client's. On Claude Models on Google Cloud (Google managed) and Amazon Bedrock, the same message ends with `this account`, and the fix is identical.